**Do cache reads count toward a Claude API workspace's input-token limit?**

Whether input read from the cache counts against a workspace's input-token rate limit in the Claude API depends on the limiter's type. One type tallies all input tokens and makes no exception for cache reads; its name is `input_tokens_per_minute`. The other leaves cache reads out of its count, and it is called `input_tokens_per_minute_cache_aware`. Each of these is a value of `WorkspaceRateLimitType`, the rate limiter type.